To make a service account a member of a workspace with a chosen role, send the Claude API a POST request on that service account's `workspaces` path, with the workspace ID and a `workspace_role` in the body. The full path is `/v1/organizations/service_accounts/{service_account_id}/workspaces`, and the endpoint is named Add Workspace To Service Account. Authenticate with an `org:admin` OAuth access token, since an Admin API key will not work here.